**Q: I tidied up the planner prompt in the road trip planner and now the reviewer never shows up. No error anywhere. What did I break?**

Most likely the "Review step" section of the planner prompt in `agents/roadtrip-planner.md`. In the road trip planner quickstart (`anthropics/claude-quickstarts`), the handoff from the planner to the reviewer agent is prompt-triggered. That section decides when the planner messages the reviewer. The user never asks for a review, and the app sends nothing to start one.

The quickstart's CLAUDE.md warns that weakening the "Review step" section makes the review step silently disappear, which matches what you saw. Restore that section, then re-run `./agents/setup.sh`, whose `ant apply` publishes file edits onto the same resources.